# How to check an end customer's ZDR approval with the Claude API Python SDK

This procedure is for companies that Anthropic has told to let their customers ("end customers") apply directly to Anthropic for zero data retention (ZDR) on Covered Models. Each end customer has a user profile, whose ID you use to attribute that customer's requests, and applies from an enrollment link that you send. Review can take several weeks, and the outcome shows on the user profile.

**1. Retrieve the profile by its ID.** The call that lists user profiles doesn't return the approval status, so fetch each profile individually.

**2. Leave out `user-profiles-` betas.** Some betas whose names begin with `user-profiles-` omit the status from the response, so send none of them.

**3. Print the programs.** In Python, with `profile_id` holding the end customer's user profile ID:

```python
import anthropic

client = anthropic.Anthropic()

profile = client.user_profiles.retrieve(profile_id)

print(profile.programs)
```

**4. Read the data retention exemption.** The value you need is at `programs.efs.features.data_retention_exemption.status`. An approved end customer's response contains:

```json
{
  "programs": {
    "efs": {
      "features": {
        "data_retention_exemption": {
          "status": "active"
        }
      }
    }
  }
}
```

**5. Move the traffic.** On this path you run two workspaces: one with ZDR for approved end customers and one with 30-day retention for everyone else. When the status reads `active`, start sending the end customer's requests through the ZDR workspace. Approval alone doesn't change how their requests are retained, so tell the end customer that ZDR applies only after you have moved their traffic.